**Q: Taplio plugin for Claude: prerequisites?**

There are two, according to Taplio's listing on the Claude marketplace. First, you need a Taplio account on a plan that includes API access, so having an account is not enough unless its plan carries that access. Second, your LinkedIn must be connected. The plugin, which lets you schedule LinkedIn content, find inspiration and read analytics by talking to Claude, runs on that Taplio account. Taplio says there is nothing to install, nothing to host, and no cookie or password shared.